Anthropic Human Review has to be off when a customer uses customer-owned storage, meaning its own bucket, with Enterprise Frontier Safeguards (EFS, in beta) on Claude Platform. With Human Review off, people at the customer's organization must review Safety Cases, so reviewers belong in the plan from the start. One more planning rule applies to the bucket: expect to use it with one Anthropic organization only.